Provisioning a Code-with-Claude Makers Cardputer involves one script and one prompt that the user has to see. The script is run from inside the `build-with-claude/` directory, the local copy of the moremas/build-with-claude repo:

```
onboard/scripts/onboard.py --apps buddy
```

The prompt concerns the device's download-mode button, and Claude is directed to pass it on to the user. To carry this out, Claude invokes and follows the `m5-onboard` skill, as laid down in the second step of the cwc-makers plugin's `/maker-setup` command in anthropics/claude-plugins-official.